**The confirmation for clearing an attestation**

The clear confirmation is the prompt that the Security posture page in claude.ai shows before clearing an attestation. Normally it depends on the refusal message you got. If your organization cannot see the comment, the confirmation does not mention the comment. If a comment could not be loaded, it adds "Clearing also deletes any comment that couldn't be loaded." For an accepted risk on an automatic control or an information-only control, it says "reason." The exception is an Accepted risk or Failed attestation on an automatic control noted as not in effect because the control's check passes.